# Budget exercise: pricing two Claude Opus services on Claude Fable 5.2

A team runs a summarizer on Claude Opus 4.8 and a chat assistant on Claude Opus 5. Both will move to Claude Fable 5.2 through the Messages API on the Claude API.

**One baseline serves both models.** Claude Opus 4.8 and Claude Opus 5 share the same rates in USD per million tokens: $5 for input, $25 for output and $0.50 for prompt cache reads. The Claude Fable 5.2 rates are $8, $40 and $0.20.

| Monthly volume | Claude Opus 4.8 or Claude Opus 5 | Claude Fable 5.2 |
|---|---|---|
| 10M input tokens | $50 | $80 |
| 2M output tokens | $50 | $80 |
| 20M cache read tokens | $10 | $4 |
| Total | $110 | $164 |

**The token counts are the weak assumption.** The assistant sent `thinking: {type: "disabled"}`, which Claude Fable 5.2 rejects with a 400 error at any effort level. That field has to go. Adaptive thinking, where the model decides when and how much to think, is always on, and thinking tokens are billed as output tokens. The lever for spending less is a lower effort level. Because `max_tokens` covers thinking plus response text, it needs another look, and response parsing should pick content blocks by `type` instead of position.

**The summarizer has extra steps.** Claude Opus 4.8 code follows the Claude Opus 5 migration steps, with `claude-opus-4-8` as the ID being replaced. It also picks up the changes specific to Claude Opus 4.8, which win wherever the two sets of instructions disagree.

**Measured numbers replace the table.** After switching, the team repeats its effort sweep (the same evals run at different effort levels), records new cost and latency baselines, and reviews system prompts, skills and other instructions written for the earlier models.